**Q: Which Zoom Billing endpoints have an `:admin` scope? Most of the ones I check seem to end in `:master`.**

Only five do. In the granular OAuth scopes reference bundled with the Zoom plugin from Anthropic's `knowledge-work-plugins` repository, these Zoom Billing endpoints list an `:admin` scope alongside `:master`:

- Get account plan information: `billing:read:plan_information`
- Get invoice details: `billing:read:invoice_details`
- Get billing information: `billing:read:billing_information`
- List billing invoices: `billing:read:list_invoices`
- Get plan usage: `billing:read:plan_usage`

The strings above are shown without their suffix. Get plan usage, for example, is listed as `billing:read:plan_usage:master` and `billing:read:plan_usage:admin`. All five are `read` scopes. Every other Billing endpoint in the file is listed with a `:master` scope only.